Client SDKs from Anthropic reach beyond the Claude Messages API. The same SDKs, in Python, TypeScript, C#, Go, Java, PHP, Ruby, and Rust (beta), also cover Claude Managed Agents, the product that runs agents in Anthropic's managed infrastructure. They cover the Admin API too, with a limit: most of the Admin API is included, but the coverage is not complete.